Every request from a ski resort's Java lift-status assistant started failing with a 400 error after one small change. The developer had told Claude Sonnet 5.6 to finish each short lookup loop within 12,000 tokens.

That value is below the floor for task budgets, the beta Messages API feature that gives Claude an advisory token allowance across an agentic loop (beta header `task-budgets-2026-03-13`). The Claude API accepts a `task_budget.total` of 20,000 tokens or more and rejects smaller values with a 400 error. Switching models does not help, because the minimum is the same on every supported model.

The fix is to raise the total to at least 20,000. In the Java and PHP SDKs the field is `taskBudget.total`. In the C# and Go SDKs it is `TaskBudget.Total`. The smallest valid object looks like this:

```json
{"type": "tokens", "total": 20000}
```